Searching mail and files, drafting and sending email, managing a calendar, and creating or updating OneDrive files are all tasks Claude can do on an Outlook.com, Hotmail, Live, or MSN account. Work that involves SharePoint, Teams, shared mailboxes, or inbox rules isn't currently covered for such an account, Anthropic's changelog says. Both the abilities and the limits apply to the Microsoft 365 connector when it is set up with a personal account.